After a colleague left a solar installer, a developer removed her address from the alert configuration for the company's quote-drafting agents. Hers was the only address, so the developer deleted the whole list. The server didn't come back after the restart.

Self-hosted Claude Managed Agents has three required email settings: `mail.host` for the SMTP server, `mail.from` for the sender, and `mail.recipients` for the people who get risk detection alerts about high-risk sessions and paused agents. None of the three has a default. Once any `mail` setting other than the password is present, the server doesn't start unless all three are set. The remaining `host` and `from` lines triggered that rule.

Naming a new recipient completes the set:

```yaml
mail:
  host: smtp.example.com
  from: cma-server@example.com
  recipients:
    - ops@example.com
```

On Docker Compose and Kubernetes, these lines belong in the settings file, and the server needs another restart.